**Hosted sessions and pasted images: permission prompts in Claude Code 2.1.275**

Hosted sessions in Claude Code 2.1.275 (September 17, 2026) changed how they handled a container restart: a permission prompt that had not been answered stayed up, instead of being asked again. Pasted and attached images were improved in the same version. They were saved in a place where Claude can open them as files without a permission prompt, and this included Desktop and VS Code.